When a tutor at a learning center declines the progress note an agent wants to enter in the student-records program, what happens to the rest of the session? The developer fears losing all the work in progress and plans a restart routine.

She doesn't need it. In the Claude SDK computer toolset, a beta feature of the Python and TypeScript SDKs, the `confirm` callable approves or refuses each call. A refused call gets an error result, and the run continues. For a refused `type` call, the model (`claude-opus-5-6` in her agent) reads exactly this:

```
The user did not grant permission to run 'type'. Do not retry it unless the user asks you to.
```

Her `confirm` only has to return the tutor's answer: `False` in Python or `false` in TypeScript refuses the call. The refusal applies to that call, and the agent loop keeps going.